**Writing your own desktop driver for Claude in TypeScript**

To let Claude control a desktop through your own code (a VNC client or `xdotool` wrapper, for example) with the computer use tool and the TypeScript SDK, extend a base class and hand it the caller's options. That class, currently in beta, is `BetaAbstractComputerToolset20260801`. One module, `@anthropic-ai/sdk/helpers/beta/toolsets`, supplies it together with four types: `BetaComputerToolsetOptions`, `BetaToolsetCallContext`, `BetaScreenshotResult` and `BetaComputerCursorPositionResult`. In this constructor, `Display` names the type of your wrapper:

```typescript
class MyDesktop extends BetaAbstractComputerToolset20260801 {
  constructor(
    private display: Display,
    options: BetaComputerToolsetOptions = {}
  ) {
    super(options);
  }
}
```